**Report first, slide deck second: can I send both goals up front?**

I figured I could put two `user.define_outcome` events into my Claude Managed Agents session at the start and walk away.

**Answer:** Send them one after the other instead. An outcome is a described result plus the rubric that a grader checks it against, and a Managed Agents session (beta) supports only one outcome at a time.

Chaining is the supported pattern. Define the report outcome and wait for its terminal `span.outcome_evaluation_end` event. A `needs_revision` result isn't terminal, because it sends the agent into another iteration cycle. Once the terminal event has arrived, send a second `user.define_outcome` for the slide deck. The session retains the history of the report outcome when the new one begins.